**I'm new to agents. If my Claude Fable 5.1 agent has the autonomy prompt and a user just asks "why is this test flaky?", will it start rewriting code?**

Anthropic's autonomy system prompt block, which tells Claude Fable 5.1 to proceed on requested work without asking permission, includes an exception for this case:

```text
Exception: when the user is describing a problem, asking a question, or thinking out loud rather than requesting a change, the deliverable is your assessment. Report your findings and stop. Don't apply a fix until they ask for one.
```

A question about a flaky test requests no change, so the instruction calls for an explanation of what the model found. Editing the code waits until the user follows up with something like "fix it." Include this paragraph when you copy the block.